**Briefing: Indices, Options and News in the CoinDesk Connector**

*What it is.* The CoinDesk Data & Indices Connector appears in the Claude marketplace under the short name "CoinDesk". The tagline reads "Access Live & Historical Crypto Data, Indices". It delivers digital asset market data, both real-time and historical, and the listing attributes this data to institutional-grade infrastructure.

*Index tools.* Indices feature in both the product's name and its tagline, and two tools serve them: `fetch_index_tick` and `fetch_index_ohlcv`. OHLCV is the standard abbreviation for open, high, low, close and volume.

*Options tools.* Options are derivative contracts that give the right, without the obligation, to buy or sell an asset. The connector devotes six tools to them:

- `fetch_options_instruments`
- `fetch_options_tick`
- `fetch_options_ohlcv`
- `fetch_options_oi_tick`
- `fetch_options_oi_ohlcv`
- `fetch_options_orderbook`

The options set repeats the two endings found on the index tools, `tick` and `ohlcv`, and adds an instruments tool, an orderbook tool and two tools marked `oi`, letters that match the initials of open interest.

*News tool.* A single tool, `fetch_news`, covers news. Its name has no further ending, which sets it apart from the market tools, whose names combine a market such as `index` or `options` with a type of data.